**I've always treated a 409 as "nothing was applied." Does that hold for `workspace_changed_concurrently` when updating a Workspace on the Claude API?**

Don't rely on that assumption here. The beta Update Workspace endpoint (POST `/v1/organizations/workspaces/{workspace_id}`) returns `workspace_changed_concurrently` with HTTP 409 when another request changed the Workspace. Your request left one setting as it is, and the error's `field` names that setting. Other changes from the same request may be in place, and the error's `message` says which ones are.

To handle it, check `field` for the setting that didn't change and `message` for what did take hold. Then read the Workspace, and send the request again if you still want the change.